Last month a podcast network restored its database from a backup, and several sessions of its show-notes agent vanished with the restore. Their drafts still sit on disk in the Kubernetes cluster, and the producers assume they can fetch them whenever they like. Meanwhile an upgrade from release 0.16.0 is on the calendar.

The upgrade sets a deadline. Upgrading self-hosted Claude Managed Agents from 0.16.0 or earlier on Kubernetes can permanently delete the `/workspace` volumes of sessions that were deleted or lost in a restore. Anything worth keeping has to be copied while the old release is still running.

The engineer first identifies the affected sessions in the log of the dispatcher, the component that manages an environment's sandboxes. He then copies the drafts out of those sessions' volumes with his own Kubernetes tools, and only afterward upgrades.